**`ModeAgent.turn`: user input first, notices second**

`ModeAgent.turn` handles one user turn in Anthropic's Python orchestration mode example, an agent whose multiagent fan-out mode is toggled on the Claude API. Its first two statements add the user's text and then whichever mode notices `_due_system_messages()` returns. The sequence is required, because a mid-conversation system message (a system-role entry within `messages`, available on supported models and platforms) has to come after a user turn. It also changes none of the cached bytes that precede the notice.

```python
self.messages.append({"role": "user", "content": user_input})
self.messages.extend(self._due_system_messages())
```